Claude Platform on AWS discounts cannot be applied retroactively to usage incurred before your private offer is accepted in AWS Marketplace. If you already have an Amazon Bedrock private offer, contact your Anthropic or AWS account representative before getting started with Claude Platform on AWS, so that your discounts are applied correctly.